A thin answer from Claude about your team's CRM or tracker may come from where you asked. In Claude Tag, systems connected to a team channel remain with that channel and cannot be used from a direct message (DM), where Claude works from your own connectors and what you paste. Ask in the channel when those systems matter. The separation also runs the other way, since a DM is invisible to every channel.